**"Honest uncertainty" (Research Desk rubric, criterion 5)**

"Honest uncertainty" is the last of five criteria in the outcome rubric for filing analyst agents in the Research Desk, a sample Claude Managed Agents workshop in Anthropic's anthropics/cwc-workshops repository. Its wording is: "anything the agent could not verify is reflected in `data_caveats` or `confidence`, rather than presented as fact." The criterion therefore gives an analyst of SEC filings two fields for flagging unverified material, and either one can carry it.